**"Still stitching" and a lost conversation**

A drone-survey agent merges hundreds of aerial photos into a map. The merge is slow, so the app tells Claude that the job is under way and supplies the finished result on a later turn. Some of those turns come back as 404 errors.

Two Claude API features meet here: async tools and message threads (beta, header `message-threads-2026-08-12`), which let a client send only new messages. Threads support async tools only in some cases. A continue request can return a 404 error if it sends a `tool_result` block with `status: "running"`, or a later block for such a call.

Keep the full conversation on the client and expect the error on both kinds of turn. On a 404 with the code `thread_not_found`, replay: send everything, new messages included, in a fresh request with `system`, `tools`, and `"thread": {"type": "create"}`.